**A partner company handed us Claude Haiku 5.5 transcripts, thinking blocks included. When we replay them nothing errors, but does the model actually see that reasoning?**

Only if their account is linked to yours. Claude Haiku 5.5's thinking blocks work in the account that produced them or a linked one, the same rule Claude Sonnet 5.5 follows. Sent from any other account, a block is dropped before the model sees it, and the request still succeeds. On the Claude API and Google Cloud Vertex AI, the beta header makes the drop visible:

```
{"type": "thinking_dropped", "reason": "organization_binding_mismatch", "path": ...}
```

Without the header the drop is silent. This is about which account made the block, not about edited history, so `prefix_mismatch_behavior` doesn't change it.